**Checking whether the app credentials were actually saved**

Bartholomew supports a small engineering office and set up several laptops last week. He can't remember whether, on one of them, he connected Claude Code to the document service with the app's ID and secret or with the bare address alone. His plan was to delete the connection and redo it just in case.

A check comes first. The document service is an MCP (Model Context Protocol) server, and `claude mcp get <name>` verifies that OAuth credentials are configured for a server. For one named `my-server`, he runs this in the shell:

```bash
claude mcp get my-server
```

If the secret still has to be supplied, it can be set only when adding the server. Bartholomew would run `claude mcp remove my-server`, then add it again with `--client-id`, `--client-secret` and the same `--scope`.